Custom Universe is a real-time engine that turns a single phone photo into an editable, photorealistic 3D scene. It placed third at the Claude Opus 4.8 Build Day hackathon in June 2026. A photographed object, such as a chair, becomes a 3D object that can be dropped into a scene, restyled with a text prompt and moved around while the rendered image updates in real time. Custom Universe relies on open-source models and algorithms and is free to use, and the team says users can run it on their own GPUs.